Marisol produces a weekly talk show over Zoom and wants a branded studio backdrop sitting behind her guests. Her developer is building it as a Zoom App. The Layers API reference in the partner-built Zoom plugin, part of Anthropic's knowledge-work-plugins repository, gives the Zoom Apps SDK method for static images such as backgrounds, overlays and borders:

```typescript
drawImage(options: DrawImageOptions): Promise<DrawImageResponse>
```

Only `imageData` is required. The `x` and `y` options set the position and both default to `"0px"`. They are of type `PixelValue`, which accepts `"Npx"`, `"N%"` or a raw number. The `zIndex` option is a number that sets stacking order and defaults to `1`. Higher values render on top, and participant videos also default to `1`, so the backdrop goes in at `0`:

```javascript
const { imageId } = await zoomSdk.drawImage({
  imageData,
  x: 0, y: 0,
  zIndex: 0
});
```